**Q: My WSL setup doesn't take any Claude Code settings from the Windows registry, so why does `CLAUDE_CODE_EVEN_MORE_DANGEROUSLY_SKIP_PERMISSIONS` complain about it?**

On Windows and in WSL, the variable needs an answer from the registry even when WSL doesn't use the registry for settings. Without one, critical-path removals keep their usual prompt or denial.

The query can fail for the whole session in a container on a WSL2 kernel, or in WSL when Windows isn't in English or interop is off. If interop is off, turn it on. In the other cases, run those removals yourself. The variable (Claude Code v2.1.311 or later) lets critical-path `rm` and `rmdir` commands run unprompted in `bypassPermissions` mode and is only for isolated environments you can afford to lose.